**Which Safety Case calls change something?**

*I'm exploring the Safety Cases API on Claude Models on Google Cloud (Anthropic managed) for the first time and don't want to alter anything by accident. What can I call freely?*

These calls for reviewing cases are read-only, and each has its own IAM permission:

```text
GET /v1/compliance/review/cases        complianceReviewCases.list
GET /v1/compliance/review/cases/{id}   complianceReviewCases.get
GET /v1/compliance/review/notices      complianceReviewNotices.list
```

They list cases, fetch a single case and list notices. The call to be careful with is `POST /v1/compliance/review/cases/{id}/respond`, the only compliance route that writes. It needs `complianceReviewCases.update`, and responding to a Safety Case closes it. Among the predefined roles, all of these permissions come only with `roles/claude.admin`, so the role that lets you browse cases also lets you close them.